The Deal Desk workshop from Anthropic has seven exercises on the Claude Managed Agents sessions API. In order, they are: list sessions, create a session, send messages and outcomes, retrieve a session, bridge the event stream, confirm gated tool calls, and delete a session. Four of them cover the session lifecycle, using `sessions.list`, `sessions.create` (with agent, environment, resource mounts and vault), `sessions.retrieve` and `sessions.delete`.